Access Transparency starts its reliable record on the day an organization enrolls. From then on, it covers human access by Anthropic personnel to content written to the Claude API on or after that date, though up to 2 hours might pass between enablement and content being covered. Views of content written earlier might also produce `anthropic_access` events, but Anthropic does not guarantee retroactive coverage, so those events cannot be counted on to appear.